**Q: Am I right that Anthropic treats Claude Code telemetry as something to have before starting an AI-native SDLC effort, and that it should feed the monitoring we already run?**

Yes on both counts. In "The path to an AI-native SDLC" (December 17, 2026), the third prerequisite is that Claude Code sessions export telemetry to a system you already monitor. With that in place, you can see usage, cost and tool failures for each team. The authors name three purposes for the data: it helps you identify bottlenecks in the software development lifecycle (SDLC), build the business case, and quickly catch technical issues. The prerequisite needs to hold for at least one team before Step 1, agreeing on targets.